**Reporting a Path B fallback**

A Path B fallback in the `rfq-to-quote` skill (Anthropic's Claude for Manufacturing plugin) occurs when a different part's model cannot be adapted and the line is built from the drawing as C2 instead. The skill requires one line naming both paths so the estimator sees which one ran, such as "Path B: PN-4402-A model not on file; built from the drawing as C2." The estimate is emitted with these values:

```
geometry_path: C2
origin: built_from_drawing
base_model_ref: null
```

The fallback and its reason become the first entry in `questions_for_estimator`.